**The `name` field of an Agent Skill**

`name` is a required field in the frontmatter of a skill's SKILL.md file, and it identifies the skill. Its value may contain only lowercase letters, numbers and hyphens, and it can be at most 64 characters long. The value should also match the name of the directory that holds the skill. A valid example for a Claude Code skill is:

```yaml
name: codebase-onboarding
```